# How to add request counters that mirror the Claude Managed Agents rate limits

Monitoring is most useful when it counts traffic the way the limits do. For Claude Managed Agents, a beta feature enabled with the `managed-agents-2026-04-01` header, that means two counters per organization, each measured in requests per minute.

1. **Aggregate at the organization level.** Managed Agents endpoints are rate-limited for each organization. A counter that lives inside one service sees only part of the traffic, so send the counts from all of the organization's services to one place.

2. **Define a create counter.** Increment it whenever your code calls a create endpoint, such as a request that creates an agent, a session, or an environment. Put these resource types in the same total, and compare that total with the limit of 300 requests per minute.

3. **Define a read counter.** Retrieve and list requests belong here. Stream requests belong here too: streaming is classed as a read endpoint, so it should not be added to the create total. Compare this counter with the limit of 1,200 requests per minute.

4. **Choose alert thresholds below each limit.** The margin is your decision. At 80 percent, for example, the create alert fires at 240 requests per minute and the read alert at 960.

5. **Test the classification with a known flow.** Run a script that creates one environment, one agent, and two sessions, then lists sessions once, retrieves one session, and makes one stream request for each of the two sessions. The create counter should rise by 4 and the read counter by 4. A create count of 6 suggests that the two stream requests were filed under the wrong class.